**Xero isn't hooked up to Claude yet. What do I need to export so it can still help me close the month?**

Two reports. When Xero is not connected or not authorised, the month-end-prep skill in Anthropic's Small Business plugin tells Claude to ask you for the Profit and Loss report for the month, plus the Account Transactions report for the same period with all accounts selected. Sending only one is not enough, because one report does not contain the other. The Account Transactions export acts as the register for the close. Claude takes this export route only when no Xero entry works; if a live Xero connection is available, it reads from that.